When does a mid-conversation effort change actually start to apply on the Claude API? It affects later turns, with one delay to plan for. If the preceding turn contained nothing but `tool_result` blocks, the previous effort continues until a user turn with new input arrives. Position matters in another way too. Although any slot is accepted for a standalone change, it belongs after all previously sent content and should remain there on subsequent requests. The message is the per-message effort entry, `role: "system"` with `content: []` and `output_config: {effort: ...}`, from beta `mid-conversation-output-config-2026-07-01` (model and platform support varies).